Luis builds a document-sorting agent with many MCP (Model Context Protocol) servers, but one filesystem server is needed in the very first step of every job. He wants its tools fully in front of Claude from the start, without holding startup for all the others.

The Claude Agent SDK handles this per server with `alwaysLoad: true` in that server's config:

```typescript
mcpServers: {
  filesystem: {
    command: "npx",
    args: ["-y", "@modelcontextprotocol/server-filesystem", "/Users/me/projects"],
    alwaysLoad: true
  }
}
```

Startup then waits for that server's tools before Claude Code sends the init message, up to 5 seconds by default, a cap that `MCP_CONNECT_TIMEOUT_MS` changes in milliseconds. The first turn gets those tools at full schema, exempt from deferral by tool search, the feature for large tool sets. A remote server with a cached tool list is different: it supplies its tools without connecting and without holding startup.